**Q: We only have a Standard-tier Key Vault. Which key types can we use for Claude CMEK?**

Just one. A Standard vault supports only software-protected RSA (`--kty RSA`), and for Claude's customer-managed encryption keys (CMEK) it must be 3072 bits or larger. The full set of supported types is:

| Type | `--kty` | Size | Vault |
| --- | --- | --- | --- |
| AES, hardware-protected | `oct-HSM` | 256-bit | Premium |
| RSA, hardware-protected | `RSA-HSM` | 3072-bit or larger | Premium |
| RSA, software-protected | `RSA` | 3072-bit or larger | Standard or Premium |

Anthropic strongly recommends the 256-bit AES option for every new key, and that means a Premium vault. Decide before you create the key, because moving an existing CMEK key from RSA to AES isn't currently supported.